**Matching a Claude sign-in or billing button to an app's theme**

A team that wants its login screen to look uniform might try to give every button the app's own typeface and brand color, or shrink the logo beside the label. Those edits aren't allowed on the sign-in and Linked billing buttons of Claude Platform OAuth (beta). Font, colors, and the logo-to-words proportion are set by the specified design. Two adjustments remain open: resizing the whole button, and picking between the light and dark variants. These are the only permitted changes to a Claude button's appearance.